**Moving a finished draft into a design tool**

The volunteer who produces a community theater's season brochure writes the copy as a Claude Doc in Claude Desktop. Her routine is to select the text, copy it, switch to Canva and paste it in piece by piece.

The Share menu has a more direct route. Claude Desktop v4.4212.0 (2026-10-29) added Send to options for partner apps, such as Canva, in the Share menu. The options appear when a Claude Doc is open on its own page, so that condition comes first. She opens the brochure's Claude Doc on its own page, opens the Share menu and picks the Send to option for Canva. Canva is one example of a partner app, and the same menu is where the Send to options for partner apps are found.